**Finding the browser in a cloud session**

A script that needs a browser binary in a Claude Code cloud session has one available without a setup script. The executable sits at `/usr/bin/google-chrome`, and the build installed there is Chrome for Testing. To avoid writing that location into the script, read it from the environment: cloud sessions set the `CHROME_PATH` variable to the same path.